Anthropic's Compliance API for the Claude Platform serves security and compliance teams in three ways. It lets them track user activity, it lets them monitor configuration changes, and it lets them integrate Claude usage data into their existing compliance infrastructure. Anthropic listed these uses when it announced the API on March 30, 2026, describing it as programmatic access for admins to audit logs across their organization.